**Q: Hooks, rules, modes, callback: which gets checked first in the Claude Agent SDK?**

Hooks come first. When Claude requests a tool, Claude Code evaluates the call in six steps, in this order:

1. Hooks
2. Deny rules
3. Ask rules
4. Permission mode
5. Allow rules
6. The `canUseTool` callback, your function for calls that still need approval

Each step can decide the call, send it to your `canUseTool` callback, or pass it on to the next step. The order explains behavior that surprises people. Deny rules and ask rules sit ahead of the permission mode, so they still apply in `bypassPermissions` mode. Allow rules come after the mode and just before the callback.